A user types "Translate 'good morning' into French," and Claude Haiku 4.5 reasons before it answers, just as it would for a tricky logic problem. When the Messages API request carries a `budget_tokens` value, this is normal: each assistant turn begins with thinking, and the difficulty of the request does not decide whether it happens. The behavior belongs to extended thinking, the deprecated mode in which the developer sets a thinking budget.